**Questions and answers on Anthropic's Enterprise AI Transformation Guide**

*What problem does the guide start from?*
It starts from a gap between plans and results in generative AI (GenAI). The foreword cites figures showing that, over the next 3 years, 92% of companies plan to invest in GenAI, while just 1 percent believe their investments have reached full maturity. Anthropic's position is that investment alone won't get companies there.

*What does the guide set out to teach?*
It explains how to implement Anthropic's three-step approach to enterprise AI transformation. In the course of that, it covers how an organization can identify high-impact use cases specific to its industry, how it can build effective business cases that secure cross-functional support, and how it can drive AI upskilling and adoption throughout the organization.

*Where does the approach end?*
The third and final step is called "Scale impact." At that point, pilots that have been successful spread across the business. Anthropic says this happens through structured rollout programs and centers of excellence.

*Does Anthropic describe its own use of AI?*
Yes. The guide shares how teams at Anthropic deploy AI across functions. The range that it gives runs from engineering and legal teams to marketing and HR.